A curriculum coordinator reviewing a tiered writing lesson asks where its earlier-grade and later-grade standards came from, since she knows the main standard was looked up.

In the `k12-lesson-differentiation` skill from anthropics/k12-teacher-skills, those two standards do not come from the Learning Commons Knowledge Graph for English Language Arts. The graph's tool `find_standards_progression_from_standard` returns no data for ELA standards, so the skill tells Claude not to call it. Claude is instead to source the prerequisite and forward standards from CCSS vertical alignment for the relevant strand, such as the prior grade's parallel standard and the next grade's parallel standard.

The teacher plan discloses this in a footer, where [strand] stands for a strand such as Writing or Language: "Standard text retrieved from the Learning Commons KG. Prerequisite and forward standard grounding reflects CCSS [strand] vertical alignment."